A release manager named Tobias asks Claude, through his team's Claude API integration, to write release notes. The content comes back correct, but the layout is not the one his team uses: breaking changes first, then fixes, then credits.

His problem is about method, and that is what a Skill on the Claude Platform addresses. A Skill teaches Claude how a team does something, such as its status report format, its review checklist or its release notes. Tobias writes his conventions into a `SKILL.md` file, uploads the folder once, and attaches it to his `messages.create` calls to `claude-opus-5`, with the required code execution tool enabled. The model reads the Skill, follows the procedure and produces notes in his team's shape. A Skill is the right pick whenever how a task gets done matters as much as what gets done.